Park rangers give evening campfire talks, and a small Go app is meant to turn their topics into slides. Its developer knows that Anthropic offers a ready-made presentation builder for Claude but needs the exact way to name it in code.

That builder is the `pptx` Agent Skill on the Claude API. In the Anthropic Go SDK it is one `anthropic.SkillParams` value with three fields: the type constant for Anthropic's skills, the skill id as a plain string, and a version wrapped in `anthropic.String`.

```go
skills := []anthropic.SkillParams{
    {Type: anthropic.SkillParamsTypeAnthropic, SkillID: "pptx", Version: anthropic.String("latest")},
}
```

Keep the slice in a variable. It goes into `anthropic.ContainerParams{Skills: skills}` under the `OfContainers` variant of the request's `Container` field, and later requests on the same container reuse it. The request also needs a code execution tool, such as `CodeExecutionTool20260521Param`.